**Why do some `tool_result` blocks in our cloud transcripts have additional text entries tacked on the end, when our local transcripts never do?**

Those entries hold connector text that travelled through a file. In some organizations, Claude can pass text to or from a connector by way of a file instead of writing it in the conversation. When that happens, the `tool_result` block in the Compliance API remote session transcript normally ends with extra `text` entries that contain the text.

Local session transcripts, which cover sessions on users' machines, do not include these entries, so the difference you noticed is expected.

For anything that scans Claude Enterprise remote transcripts, read both tool inputs and tool results. Text that Claude sent to a connector may appear only on the result side, and an entry can also be missing.